**Q: I review a lot of households. Am I right that the comparison table in the estate brief keeps the same layout every time?**

Yes, by design. The estate-and-tax-brief skill in Anthropic's Claude for Financial Advisors plugin gives the table one row per account or position and four columns, with these headings in this order: Account / Position, Intended per plan, Actual titling / beneficiary, and Match?. Claude is told to keep the headings as written and put nothing between them. Anything extra, such as a value or a note, goes after Match?. The skill's reason is the use you describe: an advisor reads this table across households, and the same four columns in the same order make it scannable at a glance.